Where should two files go in a florist chain's ordering assistant on the Claude API? One is the substitution policy, which only the company running the assistant can edit and which changes with the seasons. The other is a list of preferred flowers that a customer uploads and wants followed.

The policy is an instruction file that only the operator controls, so it can travel in a `role: "system"` message, on a model that accepts system messages. The app loads it once. When the policy is revised, the app appends the updated version and leaves the earlier one in place, because on models with preserved thinking, deleting or rewording a system message makes the thinking after it invalid.

The customer's list is a file the user expects Claude to follow, so it can go in a user message. A file the user wouldn't expect Claude to trust goes only in a `tool_result` block.